**`select:accept` and `confirm:no` in Claude Code's `Settings` context**

`select:accept` and `confirm:no` come from Claude Code's `Select` and `Confirmation` keybinding contexts, but the `Settings` context, which covers the settings menu, reuses them with its own behavior. There, `select:accept` is bound to Enter and Space and changes the selected setting or opens its submenu. `confirm:no` is bound to Escape and closes the panel. Despite its name, it declines nothing in Settings: every change takes effect the moment you make it, so the panel closes with your changes already saved.